The `jti` claim is the unique ID of a Claude Tag identity token, but a gateway must not treat a repeated `jti` as a replay. In Federated agent access, Claude reuses one token for a session's requests to the same gateway for about five minutes, half the token's lifetime, or until the gateway answers 401 to it; this is current behavior and may change. A busy session can also use many tokens simultaneously. Gateways thus see new `jti` values often and the same one on many requests. Google Cloud and an authorization server each see a token once per exchange.